**How does the alts brief judge whether a household is over or under its alternatives allocation?**

The alts-brief skill in Anthropic's Claude for Financial Advisors plugin handles this with its "alts % vs. target" flag. It measures alternatives as a share of household AUM (assets under management) against the IPS target allocation, and it flags meaningful drift in either direction, above or below the target. Claude is told to prefer an allocation percentage that the platform itself reports over one that Claude computes. It must also note where the target came from, such as a connected platform or the advisor.